Before picking a bucket for customer traffic on Claude Platform, consider whether another Anthropic organization was expected to use it too. Attachment makes the bucket exclusive: from then on, only the organization that attached it can use it for customer-owned storage. A company meets this limit when it sets up the workspace that has Enterprise Frontier Safeguards (EFS) on and selects its bucket for that workspace's storage.